`allowed_invite_domains` never reaches the decision table in a sample first run of the Compliance API's daily Security posture check, the comparison of stored attestation activities with current endpoint results. Nothing is stored for the control, and the response gives it `status` `descriptive` with `attestation` `null`. Set-aside rule S4 skips any entry whose `status` is `descriptive`, `not_applicable`, or `not_evaluated`, so this control is set aside and not compared.